**`claudeCode.usePythonEnvironment` in VS Code**

`claudeCode.usePythonEnvironment` is the setting that configures automatic Python virtual environment activation for Claude Code in VS Code. Claude Code 2.1.21 added this activation on January 28, 2026, as a VS Code feature. Its purpose was to ensure that `python` and `pip` commands used the correct interpreter.